**Q: Our marketing lead wants to prepare a campaign now and have it go out later. My understanding is that the Resend connector for Claude can schedule that. True?**

That's correct. Resend calls these campaigns broadcasts, and the Resend connector in the Claude marketplace supports scheduling for them. It can create, send, list, get, update and remove broadcast campaigns, so an AI agent can set one up, revise it and send it. Broadcasts also support personalization placeholders and preview text. The connector's broadcast tools include `create-broadcast`, `compose-broadcast` and `get-broadcast`, and your marketing lead can ask for the work in natural language.